**Q: We already run Claude Code through our LLM gateway. I assume Claude for Excel keeps the gateway token in the OS keychain too?**

No, the two products store credentials in different places. Claude Code keeps its gateway credentials in the operating system's keychain or in environment variables. The Claude Office add-ins (Claude for Excel, PowerPoint, Word, and Outlook) keep theirs in browser localStorage, inside the sandboxed iframe in which the add-in runs. So when you extend a gateway deployment from Claude Code to the Microsoft 365 add-ins, expect the add-in's credential to live in that localStorage and not in the keychain or environment variables that Claude Code uses.